**Reviewing a teammate's pull request that "turns on programmatic tool calling." What must the `tools` array contain for me to approve it?**

Look for two entries. The first is the code execution tool, at version `code_execution_20260120` or later. The second is the custom tool, which needs `name`, `description`, `input_schema` and an `allowed_callers` list naming code execution. That list lets code written by Claude call the tool. In the Anthropic Python SDK, the argument to `client.messages.create` looks like this:

```python
tools=[
    {"type": "code_execution_20260120", "name": "code_execution"},
    {
        "name": "query_database",
        "description": "Execute a SQL query against the sales database. Returns a list of rows as JSON objects.",
        "input_schema": {
            "type": "object",
            "properties": {
                "sql": {"type": "string", "description": "SQL query to execute"}
            },
            "required": ["sql"],
        },
        "allowed_callers": ["code_execution_20260120"],
    },
]
```

Confirm also that the request's model supports the feature, as claude-opus-5-6 does.